**If I give Claude the bash tool, does it run shell commands on Anthropic's servers? I'm new to this and not sure where my files would end up.**

No. The bash tool in the Claude API is a client tool, which means execution happens on your side. Claude never runs a command itself. When the tool is included in a request, Claude answers with a `tool_use` block, a piece of the response that names the shell command it wants. Your application owns a bash session, runs that command there, and sends the output back to Claude inside a `tool_result` block. Any files that a command creates therefore live wherever your application's bash session runs.